**Loud and quiet failures: how `limited` networking blocks show up in Claude Managed Agents**

A Managed Agents environment with `limited` networking denies egress by default and opens only what `allowed_hosts`, `allow_package_managers` and `allow_mcp_servers` permit. A gap in that configuration surfaces in different ways, and to different parties.

| Gap | What happens | Who sees it |
| --- | --- | --- |
| Agent declares MCP servers that are not allowed | Session creation fails with a 400 naming the blocked hosts | The API caller |
| `packages` used without `allow_package_managers: true` | The request fails with a 400 | The API caller |
| `web_fetch` on a URL whose host is unmatched | An error result replaces the page | The agent |
| `web_search` finds pages on unmatched hosts | Those results are omitted | Visible only as fewer results |
| `allowed_hosts` lists no hosts | No `web_fetch` or `web_search` call returns a page or result | The agent |

The first two rows stop the request, so they are hard to miss. The MCP error also says which hosts to allow, through `allow_mcp_servers: true` or entries in `allowed_hosts`.

The remaining rows happen while the agent is working. A refused `web_fetch` produces an error result that is delivered to the agent as the outcome of its tool call. A filtered `web_search` simply lacks the entries from hosts that the list does not match.

Consider an agent asked to compare three vendors when only one vendor's host is listed. Its searches return material from that one host, and fetches aimed at the other two return error results. When output from a `limited` environment looks one-sided, compare the hosts the job needs against `allowed_hosts`.